**Can cleanup delete a CMA sandbox that is being resumed?**

Suppose a message arrives for a CMA session whose sandbox has been suspended for longer than the `-retention-days` limit. The sandbox is not swept away mid-resume. Before resuming it, the handoff (the step that passes the work item to the pod) writes a fresh `anthropic.com/last-active` stamp. In addition, neither the ended-session rule nor the age rule acts on a session with a handoff still in flight. Both protections belong to `cma-dispatcher`, which provisions the session pods on Kubernetes and runs the sweep.